A city's building-permit checker runs as a multi-turn agent on the Claude API. Its developer read through the request-building code twice and concluded that prompt caching, which bills already-processed input at the model's lower cache-read rate, must be working. The code cannot settle that question. The usage fields in each response can.

Once the loop has warmed up over a few turns, compare three numbers. `cache_read_input_tokens` should be far larger than regular `input_tokens`. `cache_creation_input_tokens`, the input newly written to the cache, should be roughly one turn's worth. A value close to the size of the whole conversation means the history is being rewritten to the cache.

The check is not a one-time sign-off. Whenever the developer changes how the prompt is assembled, such as reordering the zoning rules or adding a field, the usage numbers need another look.